# An HTTP `GET` is not always an IAM `Get`

Several compliance routes on Claude Platform on AWS use the HTTP method `GET`, yet IAM wildcards such as `aws-external-anthropic:Get*` match on the action name, and the names begin with different verbs.

Consider first the Activity Feed of the Compliance API, which is the audit log for the whole organization and contains access transparency events. Its route is `GET /v1/compliance/activities`, and its action is `ListComplianceActivities`. The name starts with `List`, so every managed policy that has the `List*` wildcard includes it and authorizes reading the feed. The action is account-scoped: it takes `Resource: "*"`, and a workspace ARN does nothing for it. Permission alone is not enough, because the route answers with an error until the organization has set up the Compliance API.

The Safety Cases API, used to review messages flagged by automated safety monitoring, names its reads with the verb `Reveal`:

- `RevealAccountComplianceReviewCases` covers `GET /v1/compliance/review/cases` and `GET /v1/compliance/review/cases/{id}`.
- `RevealAccountComplianceReviewNotices` covers `GET /v1/compliance/review/notices`.
- `RevealAccountComplianceReviewItem` covers `GET /v1/compliance/review/items/{id}`.

Of these three, the item action alone authorizes reading the prompts and responses of flagged messages. Holding the case and notice actions gives no access to that content.

Neither `Get*` nor `List*` matches these three actions, nor the fourth Safety Cases action, `RespondToAccountComplianceReviewCase`. This holds for both effects. Allowing the two wildcards grants the Activity Feed action and nothing from Safety Cases, while denying them blocks the feed action and leaves any granted Safety Cases action untouched.